**Q: If I ack a page and then go quiet while digging in, the On-Call Kit won't have Claude page me again, right?**

Right. The `ONCALL.md` policy in Anthropic's On-Call Kit calls this state "ack-then-silence" and tells Claude: "Never re-page an acked incident on your own."

You may get a reminder, though. When a page was acknowledged, nothing has followed for a set period, and the page condition persists, the policy has Claude post one and only one nudge in the thread, naming the signal that is still firing. The template's placeholder for that period is 30 minutes, and your team sets the real value. As with the other states on the paging ladder, this one gets a line in `paging-log.md`.